**Both Claude Opus 4.7 and Claude Opus 5.6 list adaptive thinking, so thinking behaves identically after an upgrade. Correct?**

No, there are two differences. Adaptive thinking lets the model decide how much to think, steered by the effort parameter, and both models have it. On Claude Opus 5.6 it is always on, while Claude Opus 4.7 is listed as plain "Adaptive" without that qualifier.

The second difference is the default effort on the Claude API:

| Model | Thinking | Default effort |
| :-- | :-- | :-- |
| Claude Opus 4.7 | Adaptive | `high` |
| Claude Opus 5.6 | Adaptive (always on) | `medium` |

A request that leaves effort unset therefore runs at `high` on Claude Opus 4.7 and at `medium` on Claude Opus 5.6, even when the model is the only thing you changed.